**`httpx2.get` for fetching a PDF to encode (Python)**

`httpx2.get(pdf_url, follow_redirects=True).content` yields the bytes of a hosted PDF, ready for base64 encoding, so a base64 request to Claude's Messages API can be built without any file on disk.

```python
import base64
import httpx2

pdf_url = "https://assets.anthropic.com/m/1cd9d098ac3e6467/original/Claude-3-Model-Card-October-Addendum.pdf"
pdf_data = base64.standard_b64encode(
    httpx2.get(pdf_url, follow_redirects=True).content
).decode("utf-8")
```

If the PDF is local, replace the download with `open("document.pdf", "rb")` and encode the result of `f.read()`. In both cases `pdf_data` becomes the `data` value of the document's base64 source.